**Would turning off the bucket's KMS key only block new writes?**

*I thought existing objects would stay readable. Customer-owned Amazon S3 bucket for Enterprise Frontier Safeguards (EFS, beta).*

Reads start to fail along with writes, and scheduling the key's deletion has the same effect. Do neither for as long as you keep the bucket.

If the key was disabled, enable it again. A scheduled deletion takes two steps: cancel it before the chosen waiting period of 7 to 30 days ends, then enable the key, because AWS leaves it disabled after the cancellation. Once the waiting period passes, AWS KMS deletes the key, and nobody can read what it encrypted.